Private-key material is refused when you upload a CA certificate for an MCP tunnel on Claude Platform (research preview), as is anything that isn't a `BEGIN CERTIFICATE` block, and the file can be no larger than 8 kB. Valid input is either pasted PEM text or a file ending in `.pem`, `.crt`, or `.cer`, chosen or dragged in. A new row with a fingerprint and expiry date confirms success. In the Claude Console, **Add certificate** under **Certificates** on the tunnel's detail page both opens the upload window and submits it.